**Why a state science standard may find no OpenSciEd lesson**

An empty result is expected when Claude searches for OpenSciEd lessons using the UUID of a state-specific Performance Expectation that lacks an exact crosswalk, because those lessons are aligned only to Multi-State (NGSS) standards. The limit matters for one case: the teacher uploaded or linked a science lesson from which neither curriculum position nor title can be recovered. Claude then passes the resolved standard's `caseIdentifierUUID` to `find_curriculum_lessons` in the Learning Commons Knowledge Graph. Under `k12-lesson-differentiation` in anthropics/k12-teacher-skills, a lesson that the teacher merely named is never looked up this way.